A financial planner needs to narrow a long list of candidate investments for a client meeting. Some candidates are individual companies and others are funds, so she asks whether a data connection for Claude names a filtering tool for each.

FactSet AI-Ready Data does. This Claude marketplace listing, which connects FactSet's financial data and analytics to Claude, includes two screener tools. One is FactSet_CompanyScreener and the other is FactSet_FundsScreener. A third tool on the funds side, FactSet_FundsETF, appears in the same list of 24 tools. The listing gives these names without describing the filters behind them. To get the tools, the planner uses "Add to Claude" on the FactSet AI-Ready Data listing.